A loyalty-points service lets a Claude agent credit customer accounts and tracks finished credits in an in-memory list. Deployments restart the process, and the team now wants it to resume interrupted sessions.

For Claude Managed Agents (beta, C# SDK), one change comes before any reconnect logic. The function that runs custom tools (tools that the client executes itself) must store each call's ID before starting and its output before sending, in storage that outlives the client. A call whose result never got sent still looks waiting in the history, and this record keeps it from running twice. For a stored call, resend the output, or send an error result saying that the outcome is unknown:

```csharp
await client.Beta.Sessions.Events.Send(session.ID, new()
{
    Events = [new BetaManagedAgentsUserCustomToolResultEventParams
    {
        CustomToolUseID = call.ID,
        Content = [new BetaManagedAgentsTextBlock { Text = "Outcome unknown: this call was started earlier." }],
        IsError = true,
    }],
});
```

The error result suits a call with a stored ID but no stored output.